Client Authorization tokens, which Zoom issues for chatbot message operations through the `client_credentials` grant, expire after 1 hour. According to the zoom-oauth skill in the partner-built Zoom plugin for Claude, this flow has no refresh step. An app whose chatbot token has run out just requests a new one:

```bash
POST https://zoom.us/oauth/token?grant_type=client_credentials

Headers:
Authorization: Basic {Base64(ClientID:ClientSecret)}
```